**Where is the Helm chart for Claude Enterprise MCP tunnels hosted, and how do I refer to it?**

The chart is published at `oci://us-docker.pkg.dev/anthropic-public-registry/charts/tunnel`. Helm commands such as `helm template` and `helm install` name it with both a version and a digest:

```text
oci://us-docker.pkg.dev/anthropic-public-registry/charts/tunnel:<chart-version>@<chart-digest>
```

Fill the two placeholders with the chart version and digest that you verified. Never let the digest go empty, because Helm then installs whichever chart the registry serves. The deployment needs Helm 3.19 or later. Once the stack is deployed, write the version and digest down beside `values.yaml`, since each later change to the install needs both.